**The SDK Architecture Pattern in the Zoom plugin's video-sdk/web skill**

`concepts/sdk-architecture-pattern.md` is the file that the video-sdk/web skill labels its master document. The skill belongs to the Zoom plugin, kept in the partner-built folder of Anthropic's knowledge-work-plugins repository. The document sets out a universal 5-step pattern for the Zoom Video SDK for Web:

1. Create client
2. Initialize SDK
3. Join session
4. Get stream
5. Use features and listen to events

A developer who wants to implement a specific feature is told to start with this file.